A subagent thread, the context-isolated event stream in which a delegated agent runs, contributes nothing to client intent under the `auto` tool permission in Claude Managed Agents (beta) multiagent sessions. There are two reasons. The client posts no messages on that thread, and the messages that the coordinator sends to the subagent do not count as the client speaking. Falling outside intent does not make the text invisible, though: the server can read it, and it can influence an `auto` decision, even toward allowing a tool call.